**Q: We still use `renderVideo()` in the Zoom Video SDK for Web. My understanding is that all participants should go into one shared container, not one each. Is that correct?**

It is. For the deprecated `renderVideo()`, the partner-built Zoom plugin's Video SDK Web reference (anthropics/knowledge-work-plugins) says to use one shared rendering control for all video streams rather than one control per participant:

```javascript
const videoContainer = document.getElementById('video-container');
const stream = client.getMediaStream();

await stream.renderVideo(videoContainer, userId, width, height, x, y, quality);
```

The reference gives three reasons. Multiple rendering controls consume excessive resources, performance degrades significantly as more participants join, and a single control handles internal layout management efficiently. It also marks `renderVideo()` as deprecated in favor of `attachVideo()`.